**Q: I pushed a `prependPlugins` list without `sec-default@builtin` through server-managed settings, yet users' mod hooks still seemed to be skipped. How do I know when the change is live in Claude Code?**

With server-managed delivery, the built-in guard (`sec-default@builtin`, which passes over some hooks of user-installed mods) stays loaded until the server confirms the settings for the session. Hooks keep being skipped until then. To verify, use a machine that runs Claude Code v2.1.299 or later, open `/plugin` in a session, and check that the note about hooks that don't run is gone. That note appears in the plugin's details and in the **Errors** tab. The same check confirms the alternative change, installing the mod as your organization's own, which keeps the guard.